**Started linking our cloud account on my office desktop. Can I finish it tonight from my laptop?**

Plan to finish on the desktop, in the browser you started with. Anthropic's Verification Portal begins saving a linking attempt once you click **I've granted access**, the button to click when the verification access setup in your cloud has finished. From then on the attempt is saved, but only in that browser, so your laptop won't have it. If a cloud admin is running the commands for you, wait until the setup is complete before clicking. Then answer the usage question if the portal asks it, and click **Verify**.